**When an MCP client must stop at authorization server metadata**

An authorization server without support for PKCE (a challenge sent with the authorization request and a verifier sent with the token request) ends the flow: the client must go no further. The signal is a missing `code_challenge_methods_supported` field, which would otherwise hold a value like `["S256"]`. A document naming a different issuer than the identifier from which its URL was built must be left unused; that comparison is made on `issuer`. Both checks are mandatory for Model Context Protocol (MCP, version 2026-07-28) clients authorizing over HTTP-based transports.